`Retrieve` refreshes a Claude message batch's status in the Anthropic C# SDK. It takes `batch.ID`, and its awaited return value is assigned back to the `batch` variable inside the polling loop, so the loop condition tests the newly fetched `ProcessingStatus`. Anthropic's C# example pauses for 60 seconds before each call by way of `Task.Delay`.

```csharp
while (batch.ProcessingStatus != "ended")
{
    await Task.Delay(TimeSpan.FromSeconds(60));
    batch = await client.Messages.Batches.Retrieve(batch.ID);
}
```